**Q: I came across a "portfolio" skill in Anthropic's claude-for-legal repo. What is it for, and when would I reach for it?**

The portfolio skill belongs to the ip-legal plugin, also called the IP Counsel plugin, in Anthropic's claude-for-legal GitHub repository. It tracks an intellectual property portfolio: registrations, renewals, maintenance fees and use declarations.

You would use it in four situations. One is checking what is coming up for renewal, and another is adding a new asset or updating an existing one. It also records that a maintenance filing was made, and it audits the register, which is its list of tracked assets, for gaps, lapses and use-in-commerce questions. The skill also receives handoffs from prosecution and clearance work.